**Reading the transcript of a cloud-hosted Cowork session**

User prompts, assistant responses, and tool calls with their results make up the transcript that Anthropic's Compliance API provides for a remote session, its term for a Cowork session running in an Anthropic-managed cloud environment. Two kinds of content are left out of that transcript: thinking blocks and images. Each request covers one session, whose identifier takes the place of `{claude_remote_session_id}` in the remote session messages endpoint:

```
GET /v1/compliance/apps/sessions/remote/{claude_remote_session_id}/messages
```